Halfway through sketching a relay server, an engineer at a moving company stops. The relay's only purpose would be to stamp the quoting service's key onto Claude's requests from Slack so that Claude never holds the key itself.

Claude Tag already does this with a Bundle credential, a secret stored on a Claude Tag Bundle for specific hosts. Claude runs a command such as `curl` against the covered host over HTTPS. Claude Tag permits the call and attaches the secret, or an access token that it obtains using the secret. The secret isn't passed to Claude.

One gap remains, and the engineer should check for it: Claude reads whatever the service sends back. If the quoting service echoes the key in a response, such as an error message quoting the request, Claude sees it. Credentials are added through the Claude Tag API, a beta for Claude Enterprise organizations only.